**Q: Wasn't the Model Context Protocol drawn up by a committee of AI companies?**

No. The Model Context Protocol (MCP) was created at Anthropic by two people, David Soria Parra and Justin Spahr-Summers. The idea began with David Soria Parra's frustration at constantly copying code between Claude Desktop and his Integrated Development Environment (IDE). He recognized the situation as a classic M×N problem, one in which multiple applications need multiple integrations, and pitched Justin Spahr-Summers on building a protocol to solve it. They open-sourced MCP in November 2024 with Anthropic's support, and other AI providers later adopted the same protocol.